`5xx` responses to an upload in the Claude Platform Plugins API leave the result open: the files might have been stored. The same holds when no response arrives, and when an error might follow your own retry, including a retry that the SDK sent by itself. In each case, find out what the first attempt stored before you continue. One `5xx` is different: a `503` with `error_code: "registration_pending"` means that the files were stored, and it has its own procedure.